**Questions and answers: remote development with the Base44 plugin**

*Which skills in the Base44 plugin deal with remote development?*
Two of them do. The Base44 plugin in the Claude plugin marketplace includes five skills in total. Of these, base44-remote-dev and base44-sandbox concern developing a Base44 app remotely, and the other three are base44-cli, base44-sdk and base44-troubleshooter.

*What does base44-remote-dev cover?*
It covers developing a Base44 app remotely from the developer's own coding agent by connecting that agent to the Base44 sandbox.

*Which coding agents can be connected?*
The listing names Claude Code, claude.ai, or any MCP (Model Context Protocol) client. Cloud agents make the connection over MCP.

*What does base44-sandbox cover?*
It covers developing a Base44 app inside Base44's cloud sandbox, again with the developer's own agent. The listing says that the implementation is remote.

*Is a local checkout needed when working with base44-sandbox?*
No. The skill's description states that there is no local checkout and that there are no deploy or push commands.

*How do the two descriptions differ in emphasis?*
The description of base44-remote-dev centers on connecting an agent to the sandbox, whereas that of base44-sandbox centers on developing inside it.

*What does the marketplace say about the plugin's developer?*
The listing carries the "Verified" developer tier, which marks plugins from developers whose identity Anthropic has verified.